**`Can't mount proc on /newroot/proc` in a container**

Running Claude Code in an unprivileged container with Bash sandboxing, which confines Claude's shell commands, can lead bubblewrap to report `Can't mount proc on /newroot/proc`. A setting addresses this error, but using it reveals process information that the sandbox normally keeps hidden, so consider that trade-off before you change it. The setting is named `sandbox.enableWeakerNestedSandbox`.